An infrastructure architect named Tomasz was drawing a diagram of where information would live if his firm adopted Anthropic's Enterprise Frontier Safeguards (EFS). EFS is Anthropic's offering that joins zero data retention (ZDR) with safeguards for detecting misuse. He needed to know which box the stored data belonged in: Anthropic's environment or his own company's.

It goes in his company's box. EFS works by storing data in cloud infrastructure that the customer controls, and Anthropic does not control that storage. On his diagram, Tomasz drew the EFS data inside the cloud environment his own organization runs and marked it as customer-controlled, leaving Anthropic's side of the drawing without it.